**Who Paycor WISE Assistant for Claude is for**

The Paycor WISE Assistant plugin for Claude is aimed at HR administrators. Its marketplace listing says that it gives them "a faster, more intuitive way to work with HR, payroll, time, attendance, and reporting information." That description names five kinds of information, and the claim about speed and ease of use is the listing's own. The plugin works by connecting Claude to Paycor's workforce intelligence experience.